**Q: Can I enforce rules on tasks, like naming them consistently and not closing them until tests pass? I'd also like to know when a teammate has nothing to do.**

The TypeScript Claude Agent SDK has a hook event for each of those. Hooks are callbacks that the SDK runs when the named event occurs.

- `TaskCreated` fires when a task is created via the `TaskCreate` tool. Enforce task naming conventions here.
- `TaskCompleted` fires when a task is marked completed. This is where you can require passing tests before a task closes.
- `TeammateIdle` fires when a teammate becomes idle, so you can reassign work or send a notification.

All three are TypeScript-only. The Python Agent SDK doesn't include them.